**List Review Cases with curl on the Claude API**

List Review Cases is a beta Claude API endpoint that returns compliance review cases, which are cases Anthropic sends to an organization about flagged messages. It covers every organization that the API key can reach, newest first by default. The call is a GET request with two headers, one for the API version and one for the bearer credential. An Admin API key with the `read:compliance_review_cases` scope can call it.

```bash
curl https://api.anthropic.com/v1/compliance/review/cases \
    -H 'anthropic-version: 2026-10-21' \
    -H "Authorization: Bearer $ANTHROPIC_API_KEY"
```